On her laptop, instructional designer Hana Yilmaz has a folder of add-ons that she built for a university's teaching staff. It isn't published on GitHub, and she would like a trial check of the folder as it stands before anything is set up for real.

The Claude API handles this case with Validate Plugin Marketplace Archive. Her folder is a plugin marketplace, meaning a place that Plugins live in. She compresses the marketplace directory into a `.zip` and uploads it to this endpoint:

```
POST /v1/organizations/plugin_marketplaces/validate_archive
```

The endpoint checks whether the uploaded marketplace would synchronize into claude.ai. It does so without connecting or storing it, so the upload serves only as a test. The archive route suits Hana because the other validation endpoint, `validate_repository`, is for marketplaces held in a public GitHub repository.